One set of Bundle changes is blocked under two separate error codes in the Claude Tag API (beta, for Claude Enterprise organizations only): adding a repository or plugin, and adding or updating a credential or domain entry. The organization's standing on customer-managed encryption keys (CMEK) separates the codes. Use of CMEK, approval for it, or a setup where Anthropic can't exclude it falls under `cmek_not_ruled_out`. The code that states that the organization uses CMEK is `cmek_operation_unsupported`.